**Positional arguments shift in PHP Models calls**

PHP code that passes arguments by position to `$client->models->list()` or `$client->models->retrieve()` needs a recount after moving to the Claude SDK for API version `2026-10-21`: `workspaceID` moves up one place, and so does `requestOptions`. Named-argument callers meet a different symptom if they still send betas, namely `Error: Unknown named parameter $betas`. Both come from removing the `betas` parameter, which now lives on the beta methods:

```php
// Before
$page = $client->models->list(betas: [$beta]);

// After
$page = $client->beta->models->list(betas: [$beta]);
```